MCP tasks in Claude Code is a feature that Anthropic announced as a public beta on Nov 6, 2026. It lets Claude Code keep working while an MCP server runs a long job. The changelog entry carried the heading "Claude Code keeps working while an MCP server runs a long job" and was labeled Beta. A task, in this sense, is a tool call that the MCP server runs as a job in the background.